An engineer building an internal audit portal for a bank wants each export of Claude records to finish with a line such as "12,000 of 12,000 received". She searches the responses for a grand total or a hash to compare against and finds neither.

The list endpoints of the Claude Compliance API return no `total_count` field and no checksum. Completeness is attested instead through a log that the exporter writes for each run. Record these items:

- the cursor the run started from (a cursor is the opaque pagination position passed between requests) and the terminal `last_id`
- how many records the run exported
- the run's timestamp and the `request-id` of the final page

The exporter pages until `has_more` is `false` and then writes that entry. Her portal can display the logged values as its evidence that the traversal reached its end.